**Is `max_tokens` the only stop that can be resumed?**

*I understood Resumable Messages as a workaround for the output limit and nothing else. What about a request that runs out of time on the server?*

Time counts as well. With Resumable Messages (beta) enabled, the Claude API can pause a turn and return a resumption token in three cases: the response reaches `max_tokens`, it reaches the server timeout, or it stops with `pause_turn`. In any of them, you can send the complete content blocks back with the token and the turn continues from the stopping point. A token isn't guaranteed, because the feature is intended for long responses and short ones might not get one.